The same provisioning command worked inside the cluster with no destination given, and now a developer at a furniture maker wants to run it under Docker Compose on a workshop server that hosts the parts-catalog MCP server. Copying it unchanged leaves out something mandatory.

In MCP tunnels on Claude Platform (research preview), both `setup init` and `setup renew-cert` write to the destination named by `--output`. Inside a Kubernetes pod, the setup component auto-detects its environment and defaults to `k8s-secret:mcp-tunnel`. Anywhere else, the flag is required. It accepts two forms:

- `dir:/path` writes to a directory.
- `k8s-secret:NAME` writes to a Kubernetes secret.

On the workshop server, a directory fits:

```bash
docker compose run --rm setup init --api-url "$API_URL" --output dir:/path
```

Later `setup renew-cert` runs on that server need `--output` as well. Helm deployments get `k8s-secret:<release>` from the chart.